`get_info_from_identifiers` is the tool that the funding-digest skill, in the partner-built S&P Global plugin of anthropics/financial-services, uses to check company identifiers before funding queries. When an identifier comes back empty or with an error, the skill reads this as meaning that the name doesn't exist in S&P Global. The fallback is to try the alias from the file `references/sector-seeds.md`, the company's legal entity name, or its `company_id` directly.